**I re-sent an instruction as a system message after compacting. For the next call, my code moves that system message down so it always follows the newest user message. Good practice?**

Leave it where it first landed. After compaction on the Claude API (beta header `compact-2026-09-04`), the request that restates an instruction, effort level or tool change orders `messages` as compaction block, kept turns (the turns that follow the block, if any), `user` message, then the `role: "system"` message. On later requests, those entries stay as they are.

New material is appended below the system message: Claude's reply, your next `user` message, and so on. Don't relocate the system message, and never let it end up before or between the kept turns, where it invalidates the kept thinking blocks after it.